`disableClaudeAiConnectors`, the Claude Code setting that turns off the claude.ai MCP connectors Claude Code fetches itself, takes effect as soon as any settings file sets it to `true`. A `false` is the same as unset and cannot undo a `true` elsewhere. For example, `false` in a project's `.claude/settings.json` does not override `true` in `~/.claude/settings.json` or in managed settings.